Sorting a removal queue by size, a developer at a parcel locker company noticed one claude.ai project with about 6,200 sessions and wondered whether it would just take more passes than the rest.

It might not go through at all. The queue relies on the Compliance API's Delete project endpoint, which Claude Enterprise organizations call with a Compliance Access Key carrying `delete:compliance_user_data`. In the new projects experience, a project with many sessions can need several calls. Above 5,000 sessions, though, the endpoint can refuse the project with 409 Conflict, the same response that a blocking session produces. A refusal of this kind deletes nothing.

The count makes a refusal possible, not certain. The developer marks projects with more than 5,000 sessions ahead of time and, if one returns 409, records it as unchanged rather than partly removed.